The choice of what to do after an inbound demand letter is triaged belongs to the lawyer, so the triage ends with a set of options to pick from. Claude is instructed to tailor those options to the triage it has just written, beginning from five defaults that do not bind it: draft the X, escalate, get more facts, watch and wait, something else. This closing device is the next-steps decision tree from CLAUDE.md `## Outputs`, which the `demand-received` skill in Anthropic's claude-for-legal litigation-legal plugin uses. In the skill's words, "The tree is the output; the lawyer picks."